When a Zoom bot has joined a meeting but is refused raw recording, the suggested thing to look at is the Raw Data entitlement in Admin settings. That hint comes from the Meeting SDK Bot (Linux) guide in the partner-built Zoom plugin, whose sample prints this line:

```cpp
cerr << "[BOT] Check: Raw Data entitlement enabled in Admin settings?" << endl;
```

The message appears whenever the Meeting SDK's permission check, `CanStartRawRecording()`, gives back anything other than `SDKERR_SUCCESS`.